A translation bureau's agent runs code in a restricted cloud environment, and that code calls Claude using a key supplied by a client company. Some runs now fail on that call while identical runs on other days succeed, which looks like random flakiness.

The pattern matches a change to Claude Managed Agents. On December 15, 2026, the Claude API started to reject more calls from Managed Agents cloud sandboxes with `limited` network access. Calls made with another organization's API key or token are one example of what gets rejected. The errors reach sandboxes in stages, so a call that still works in one sandbox can fail in another.

The developer should list every Claude API call made from inside `limited` sandboxes, check whose credentials each one uses, and move the affected calls, following Anthropic's guidance on Claude API restrictions in limited sandboxes.